# Worked Example: Reading the product-legal Risk Calibration Table

The cold-start-interview skill of the product-legal plugin (Anthropic's claude-for-legal repository) names the risk calibration table as its key output. The skill supplies this sample, whose rows are illustrative:

| Issue seen | How often | Typical call | Example |
|---|---|---|---|
| New data collection | 8/10 | PIA required, rarely blocks | "Analytics event added — PIA done, shipped" |
| Third-party integration | 6/10 | DPA check, rarely blocks | "Stripe webhook — existing DPA covers it" |
| Comparative marketing claim | 3/10 | Substantiation required | "'Fastest' claim blocked until benchmarks" |
| Children's data | 1/10 | **Blocked pending full review** | "School district pilot — COPPA review first" |

A PIA is a privacy impact assessment, a DPA is a data processing agreement, and COPPA is the US Children's Online Privacy Protection Act. In the sample, the most frequent issue rarely blocks, while the rarest one is blocked pending full review.

A real table comes from the user's seed documents, which are counsel's recent launch reviews. For each launch, Claude is told to record what was raised, what was blocked and what was waved through. From the same documents it also extracts the categories actually checked (formal framework or freestyle), the output format with its length, tone and structure (memo, ticket comment or checklist), and common patterns. The skill treats an issue seen across multiple launches as a systemic thing to note.

Earlier, in Part 2, the interview asks counsel directly about the same dividing line. The skill labels "P0 vs. FYI" the key question there, where P0 means a launch blocker. Claude asks for something counsel blocked a launch over, something that looked scary but got a "ship it," and the thing product managers keep asking about that is almost never a problem.